An Anthropic telemetry destination, which is an OpenTelemetry OTLP/HTTP endpoint belonging to an organization, can be set not to receive traces and still hold on to all of its other settings. Whether traces currently go to it is a true-or-false value. The Anthropic Terraform provider exposes that value in the `anthropic_telemetry_destination` data source as the Boolean `traces.enabled`.